Picture a session in self-hosted Claude Managed Agents (beta) that a worker claimed moments ago. It has a memory store attached, its status is now `idle`, the stop reason reads `requires_action`, and its events include no error. That combination is the signature of a memory store that the worker could not mount. Because the session stays silent about this kind of failure, searching its events will not reveal why it happened. Open the log of the worker that made the claim to find the cause.